Because one Zoom App may be loaded in several different places inside the Zoom client, such as a meeting sidebar or the main client panel, its code needs a way to learn where it is right now. According to the partner-built Zoom plugin for Claude in Anthropic's knowledge-work-plugins repository, the answer comes from the configuration call of the Zoom Apps SDK, made with a `capabilities` list and `version: '0.16'`. The response carries the current location in its `runningContext` property.

```javascript
const configResponse = await zoomSdk.config({
  capabilities: ['getMeetingContext', 'getUserContext', ...],
  version: '0.16'
});
console.log(configResponse.runningContext);
```